**Briefing: configuring a Zoom App's environment and skills**

For in-meeting apps, the partner-built Zoom plugin in the anthropics/knowledge-work-plugins repository sets out both the skills Claude should draw on and the configuration values the app reads from its environment.

The skill chain runs in this order:

```
zoom-apps-sdk  -->  oauth  -->  zoom-rest-api (optional)
```

The `zoom-apps-sdk` skill comes first and is the primary one, `oauth` follows for authentication, and `zoom-rest-api`, used for server-side API calls, closes the chain as an optional step.

Four environment variables appear in the plugin's in-meeting apps guide:

| Variable | Value |
|---|---|
| `ZOOM_APP_CLIENT_ID` | From Marketplace App Credentials |
| `ZOOM_APP_CLIENT_SECRET` | From Marketplace App Credentials |
| `ZOOM_APP_REDIRECT_URI` | Your server URL + `/auth` |
| `SESSION_SECRET` | Random string for cookie signing |

Where each value originates splits the four into two groups. The client ID and the client secret are both taken from the App Credentials in the Zoom Marketplace. The other two are supplied by the developer. `ZOOM_APP_REDIRECT_URI` is formed by appending the path `/auth` to the address of the app's own server, and `SESSION_SECRET` is any random string, which the app uses to sign its cookies. Three of the names carry the `ZOOM_APP_` prefix; `SESSION_SECRET` is the one that does not.